On a cloud virtual machine, Tomasz lets Claude Code work through deployment scripts with few interruptions. After an update, one step no longer went through automatically: a request that fetched credentials from the machine's metadata service.

The cause is the Containment Escape rule in auto mode, the Claude Code permission mode that approves actions automatically. Claude Code 2.1.257 (September 1, 2026) added the rule, and from that release three kinds of action were no longer auto-approved:

- cloud metadata-credential fetches
- egress evasion, meaning getting around limits on outbound network traffic
- cross-tenant reach, meaning access into another tenant's resources

The rule has one exception: these actions can still be auto-approved when the environment marks them as expected. Tomasz's credential fetch falls in the first category, so auto mode approves it automatically only if his environment marks it that way.